**Why a Claude tab plugin's hooks run in a Code session**

When a hook or program runs in a Claude Desktop Code session and nobody set it up there, it may belong to a plugin from a marketplace that the user added in the Claude tab on that computer, even long ago. Not every such plugin carries over, since some remain limited to the Claude tab. An administrator of a third-party (3P) deployment blocks the whole group by limiting marketplaces in Claude Code's managed settings. The cause is v20.12914.0 of 2026-12-31, which extended user-added marketplace plugins to Code sessions.